**The Google Slides plugin for Claude**

The Claude marketplace lists a Google Slides plugin at https://claude.com/marketplace/plugins/google-slides. It connects Google Slides to Claude, and its short description reads "Read, edit, and add slides to your presentations." Once the connection is made, Claude can look at what a presentation contains and can also change it.

The plugin's abilities fall into five groups. The first is reading: Claude can summarize a deck, which is a presentation taken as a whole set of slides. The second concerns structure, since Claude can add slides and reorder the ones already there. Text is the third group, and Claude can both write it and restyle it. The fourth is inserted content, which covers tables, images, and charts from Google Sheets. The fifth draws on other files: Claude can bring slides from another presentation into the one being edited.

One condition sets the scope of all this work. Claude operates on presentations that the user links to. The Google Slides plugin alone is therefore suited to a deck that already exists and whose link the user supplies. Two further tasks depend on a second connection: finding a presentation by its name and creating a new presentation. For either one, the user connects Google Drive in addition to Google Slides.